**Prompt trimming as a latency lever**

Trimming the input prompt on the Claude API can be a significant latency lever when a product is near real time and judged on time to first token (TTFT), the wait before any response appears. In the Claude Cookbook's November 2, 2026 example, a phone line had a 0.70-second p90 (90th percentile) TTFT on Opus 5.5 at medium effort, so the half second added by growing a prompt from 17,000 to 200,000 tokens was a large share of it. The same half second was a small part of the chat agent's 6.1-second median per task, where writing output took most of the time.